Batch requests on Claude Platform commonly need somewhere from 5 minutes to 1 hour before they finish. A cached prompt prefix with the standard 5-minute minimum lifetime is a poor match for that range, since the work often runs longer than the lifetime. When choosing a prompt caching lifetime for Message Batches API jobs, a developer will typically do better with the 1-hour cache than with the 5-minute cache, as the longer entry can raise the number of cache hits.